The backend interface in Claude for commerce is the layer you implement so that the open-source blueprint's agent can reach your services. For the shopping agent it spans catalog, cart, preferences, order, policy, and fulfillment services. A pilot does not have to implement all of it. Search and product details can be built for real, with everything else left as stubs.